A company-wide newsletter can be laid out in four parts, each headed by an emoji code: ":megaphone: Company Announcements", ":dart: Progress on Priorities", ":pillar: Leadership Updates" and ":thread: Social Updates". The priorities part nests sub-areas under areas, as in this excerpt:

```
:dart: Progress on Priorities
- Area 1
    - Sub-area 1
    - Sub-area 2
    - Sub-area 3
```

This template is the example format shown to Claude in company-newsletter.md, a guide in the internal-comms skill of Anthropic's anthropics/skills GitHub repository.